"Static content first" is the ordering rule for Claude API prompt caching. Material that stays the same from call to call goes at the start of the prompt, and anything that varies goes after it, so the unchanged part forms a prefix that the cache can serve. Rearranging a prompt this way is still a change to the prompt. Run the reordered version through an eval, a set of test tasks that checks output quality, before adopting it.